**Four questions about running preserved thinking in production**

On Claude API models with preserved thinking (Claude Fable 5.2 and 5.1, Claude Mythos 5.2 and 5.1, Opus 5.5+, Sonnet 5.5+ and Claude Haiku 5.5), each `thinking` block's `signature` records the `system` prompt, the `tools` and the messages that preceded it. When a later request alters any of these, a prefix mismatch results, and `prefix_mismatch_behavior` governs the outcome.

*What do the two values do?* With `"error"`, the request fails loudly, which fits a harness where a mismatch can only be a bug. With `"drop_block"`, the request is still served, but the reasoning after the edited point is lost. That degradation makes `"drop_block"` a production stopgap.

*Can we rely on the default?* No. Defaults vary from model to model and from surface to surface, and omitting the field can mean the check is recorded without being applied. Write the value into the request yourself.

*We prefer loud failures. Can we ship `"error"` today?* Only if no measured cause is still unfixed. Suppose you know that your harness trims old tool results and you have not yet changed that code. `"error"` must stay out of production until that cause is fixed, because affected requests would fail for a reason you already know about.

*What should trigger an alert?* The first `prefix_binding_mismatch` entry in a conversation. A stale thinking block fails again each time a later request replays it, so one edit early in a long session keeps producing entries. A total count therefore overstates the damage, while the first entry per conversation shows which conversations broke.